**Vulcan Technologies founders: engineers?**

Neither one had a traditional engineering background. CEO Tanner Jones and Aleksander Mekhanik co-founded Vulcan Technologies in April 2025. The company, part of Y Combinator's S25 batch, works on the complexity of regulatory code. Mekhanik studied ML and mathematics in college. Jones had last programmed in a high school AP JavaScript class, where the students wrote their code with pen and paper. Anthropic profiled Vulcan in a November 17, 2025 article about three YC startups building with Claude Code, presenting it as a case of non-technical founders launching a product.